The data handling status of progress updates is "Eligible" for zero data retention, with one condition attached: restrictions apply to Covered Models. The applicable endpoint is `/v1/messages` with `thinking`. Progress updates are the short notes that supported models, such as Claude Opus 5.5, write between tool calls. Their display setting, `thinking.display` set to `"updates"`, is in beta on select models and is available only on the Messages API.